**Can I send a screenshot and my retrieved passages in one message?**

*I'm new to the Claude Messages API. My app fetches passages from our docs, and users sometimes attach a screenshot or a document. Do the passages need a message of their own?*

They don't. A `search_result` block, the content type that carries a passage together with its source and title so Claude can cite it, is allowed next to any other kind of content block in a user message. A common layout is one or more search results followed by a `text` block holding the question, and image blocks or document blocks can be added to that same message. This freedom applies to the top level of a user message. The content array of a `tool_result` follows a stricter rule and can't mix search results with other block types.